**Worked example: a handover summary for the closed Claude Science desktop app**

Dana's research group used the Claude Science desktop app before it closed and Claude Science moved into Claude. Most members were on an Enterprise plan, and one visiting collaborator had a personal Pro subscription. A new group coordinator asks Dana four questions.

*Were all of us under the same agreement?* No. The Enterprise members were covered by Anthropic's Commercial Terms, which also applied to Team users. The visitor on Pro was covered by the Consumer Terms of Service, as a Max user would have been.

*Who was OAuth sign-in meant for?* Dana checks the app's legal page on OAuth, the token-based authentication method. It is reserved for purchasers of Claude Pro, Max, Team and Enterprise subscription plans, and its purpose is ordinary use of Claude Science and Anthropic's other native applications. Both the Enterprise members and the Pro visitor were on eligible plans. Dana adds the warning that Anthropic reserves the right to enforce these restrictions and may do so without giving notice first.

*Where can I read about Anthropic's trust and safety practices?* Dana passes on the two places that the legal page lists: the Transparency Hub (anthropic.com/transparency) and the Anthropic Trust Center (trust.anthropic.com).

*What if someone discovers a security flaw?* Anthropic runs its security program through HackerOne, so the finder fills in Anthropic's HackerOne submission form to report the vulnerability.